`POST /v1/messages/batches` is the Claude API endpoint that creates a Message Batch. A Message Batch is a group of Message creation requests submitted together, and the Message Batches API processes those multiple Messages API requests at once. In the beta Create a Message Batch call, the individual requests go into the body's `requests` array, and each entry describes one Message to create.